**`claude plugin validate` printed `plugins[2] plugin.json →` and something about Claude Desktop. How do I read this output?**

When Claude Code validates a plugin marketplace, its messages identify a plugin entry by its index in the `plugins` list. You'll see the index in either of two notations, `plugins.1.source` or `plugins[1].source`, and both point at the same field of the same entry.

A prefix made of an entry index plus `plugin.json →`, like your `plugins[2] plugin.json →`, means the message concerns that plugin's own files, so look in the plugin and not at its entry in `marketplace.json`. As for the other line, warnings that mention Claude Desktop flag names that Claude Desktop rejects.